Two parts of a property-inspection app call Claude. A central server drafts reports for every surveying firm, and a separate worker is started for one firm at a time. The developer wants both charged to the right firm, and wants the worker unable to charge anyone else.

Linked billing (beta, Claude API), under which customers pay through their own Claude organization, offers two billing routes. Both go through the operator service account, the non-human account chosen to bill for the OAuth app.

- **Its own credential:** the account makes the request and names the customer's user profile. This suits the central server.
- **The customer's own OAuth access token:** a request with this token counts as the operator service account, yet it can bill only that one customer. This suits the worker.

Only requests that send `billing_policy` need the beta header `user-profiles-billing-2026-10-01`.